Before a meeting with his chief financial officer, a deputy legal head wants to back a recommendation with what peers at other companies have said. Anonymous opinion will not do, because the CFO always asks where a claim came from.

The L Suite's listing for its Lloyd plugin in the Claude marketplace speaks to both parts of his problem. According to that listing, Lloyd connects users with "the collective knowledge of 5,000+ inhouse counsel in The L Suite community." In-house counsel are lawyers employed within a company. The L Suite also describes this knowledge as "cited & sourced," which is the point that matters when someone asks for the origin of a statement. The listing marks access as members only, so he needs to be a member of The L Suite before using the listing's "Add to Claude" link.